# How to write the `get_forecast` tool with the Ruby MCP SDK

These steps build the forecast tool of the example Model Context Protocol (MCP) weather server, using the Ruby MCP SDK 1.6.0 or higher and the National Weather Service (NWS) API.

1. **Declare the tool.** In `class GetForecast < MCP::Tool`, set `tool_name "get_forecast"`, `title "Get Weather Forecast"`, `description "Get weather forecast for a location."` and `annotations(**WEATHER_TOOL_ANNOTATIONS)`, a shared hash of hints that marks the tool as read-only and reliant on an outside service.
2. **Bound the inputs.** Require two numbers: `latitude` with `minimum: -90` and `maximum: 90`, and `longitude` with `minimum: -180` and `maximum: 180`.
3. **Describe the output.** Declare an object requiring `latitude`, `longitude` and `periods`. The `periods` array runs soonest first, and each item requires `name`, an integer `temperature`, `temperature_unit`, `wind_speed`, `wind_direction` and `detailed_forecast`.
4. **Write `call`.** It is a class method under `class << self`, with the inputs as keywords plus `server_context: nil`.

```ruby
class << self
  def call(latitude:, longitude:, server_context: nil)
    points_data = make_nws_request(format("%s/points/%.4f,%.4f", NWS_API_BASE, latitude, longitude))
    forecast_url = points_data.dig("properties", "forecast") if points_data.is_a?(Hash)
    return error_response("Unable to fetch forecast data for this location.") unless forecast_url

    forecast_data = make_nws_request(forecast_url)
    return error_response("Unable to fetch detailed forecast.") unless forecast_data.is_a?(Hash)

    periods = (forecast_data.dig("properties", "periods") || []).first(5)
    return error_response("No forecast periods available.") if periods.empty?

    # Build the forecast hash and text, then return the response.
  end
end
```

`NWS_API_BASE` is `"https://api.weather.gov"`, `make_nws_request` returns parsed JSON or `nil`, and `error_response` returns a result flagged as an error. The first request finds the forecast URL for the point, and the second fetches it. Coordinates are cut to four decimals because NWS redirects longer ones, and only the next five periods are kept.